An unexpected request to sign in can appear in the Claude Code extension for VS Code, and the extension normally handles it by opening a sign-in screen on its own. Use that screen to log in. Should the screen fail to appear, reload VS Code with the **Developer: Reload Window** command from the Command Palette. This advice applies when the chat panel displays the text `Not logged in · Please run /login`.